A backend engineer expects that turning a pile of filings into an organized reference will mean writing a scheduler, a queue and several services. He wants to know how many moving parts he has to launch.

In the knowledge-wiki quickstart from the anthropics/claude-quickstarts repository, the build is one Claude Managed Agents session running one dynamic workflow, described in one message. The workflow run proceeds in stages:

1. Each batch of documents goes to an extractor.
2. A resolver works the top gaps that the extractors flagged.
3. Consolidation follows: analyzers check what was filed against the documents, and an organizer tidies the whole wiki.

The result is a knowledge wiki, plain markdown in a Managed Agents memory store, with provenance on every fact. Managed Agents, which is in beta, supplies the sessions, agents, memory stores and dynamic workflows.